Writers who want Claude's help with drafting Bluesky posts, making them accessible, handling threads, planning an editorial schedule, working with public evidence or reviewing drafts can find fifteen workflows for that work in a single Claude marketplace plugin. The workflows consist of instructions only, with no live Bluesky integration and no posting. The plugin that packages them is Bluesky Posts Skills by Automations.app.